# Four Working Files of the S&P Global Earnings Preview, Compared

While researching a company, the `earnings-preview-single` skill (S&P Global plugin, `anthropics/financial-services` repository) has Claude save tool results under `/tmp/earnings-preview/`. Phases 4 and 5 produce four files. All four are written immediately after the relevant call returns, but they differ in origin and layout.

| File | Filled from | Layout |
|---|---|---|
| `kensho-findings.txt` | Kensho Grounding `search` | Text blocks |
| `financials.csv` | `get_financial_line_item_from_identifiers` | ticker, period, line_item, value, source |
| `segments.csv` | `get_segments_from_identifiers` | ticker, period, segment_name, revenue, source |
| `earnings-dates.csv` | `get_earnings_from_identifiers` | ticker, earnings_date, call_name, source |

`kensho-findings.txt` is the only one of the four that is not a CSV. It grows after each search, not after all of them. A block lists the query, the date it was run and a category (estimates, analyst_ratings, risks, news or sector), followed by findings that each carry an excerpt, a source URL, and a publication name with its date if available.

`financials.csv` is appended once per line-item call. Values go in exactly as returned, neither rounded nor converted, and the `source` column names the exact MCP function call with its parameters:

```
D,Q4 2024,revenue,3941000000,get_financial_line_item_from_identifiers(identifier='D',line_item='revenue',period_type='quarterly')
```

`segments.csv` holds revenue by business segment. Its call uses `segment_type="business"`, `period_type="quarterly"` and `num_periods=8`.

`earnings-dates.csv` exists to annotate the report's stock chart. It lists past earnings dates that fall inside the 12-month price window, each with its call name:

```
D,2025-05-02,Q1 2025 Earnings Call,get_earnings_from_identifiers(identifier='D')
```